**Lab exercise: get the plan in place before the todo list**

*Goal.* Using the Python SDK and the Claude Messages API, arrange for an executor model (the faster one doing the task) to consult the beta advisor tool at its most useful moment. The beta header is `advisor-tool-2026-03-01`.

*Step 1.* Declare everything in a single `tools` array. Server-side and client-side tools sit together:

```python
tools = [
    {"type": "web_search_20250305", "name": "web_search", "max_uses": 5},
    {"type": "advisor_20260301", "name": "advisor", "model": "claude-opus-5-6"},
    {
        "name": "run_bash",
        "description": "Run a bash command",
        "input_schema": {
            "type": "object",
            "properties": {"command": {"type": "string"}},
        },
    },
]
```

One turn may include a search, a consultation and a `run_bash` call, and the advisor's plan can influence which tool comes next.

*Step 2.* Add your agent's todo list tool to the same array.

*Step 3.* Prepend Anthropic's suggested coding prompt, which reinforces calling early. Then write one sentence of your own telling the executor to call the advisor before the todo tool, so the plan funnels into the list. Name whichever planner-like tools your agent has.

*Step 4.* Run a task and label each action. Finding files, fetching a source and seeing what's there count as orientation. Writing, editing and declaring an answer are substantive work. The call should fall after orientation and before any writing, any commitment to an interpretation, or any building on an assumption.

*Step 5.* Compare total tool calls and conversation length with a run lacking the advisor. On coding and agent tasks, higher intelligence at similar cost comes when those totals drop, and an early first call, after a few exploratory reads, is one of the two timings behind that.